Dmitri owns a bicycle repair shop and has made his own spring poster in Canva. He has no design training and no colleague to ask whether the eye lands on the right thing first or whether the poster is accessible.

The Canva plugin for Claude includes a design-feedback skill that fits his question. It gives structured feedback on two aspects of a Canva design: its visual hierarchy and its accessibility. Dmitri does not need special commands, because the plugin takes requests in plain language once installed. The plugin's listing offers an example prompt that he can use as written: "Give me feedback on this design's visual hierarchy". The plugin requires connecting to the Canva MCP server, so that connection has to be set up first.